A developer who wants to join a Zoom meeting through the Meeting SDK may assume that the meeting link from the REST API is the way in. The Zoom plugin for Claude, partner-built and published in Anthropic's knowledge-work-plugins repository, flags that assumption as a common mistake. Its guide "Meeting Links vs Embedding (REST `join_url` vs Meeting SDK)" treats links and embedding as separate choices, and the link it warns against using for an SDK join is `join_url`.